Two engineers at an agricultural sensor company disagree about a data class. One reads Anthropic's flagged cases over HTTP, the other from the company's cloud bucket, and they want a single model for both.

A shared model is workable, with some optional fields. Besides serving Safety Cases through the Safety Cases API (in beta, part of the Compliance API), Anthropic can write them to a bucket in your own cloud account as Safety Case files. The files are another way to read and respond to Safety Cases, and they use the API's field names. The differences in which fields exist run both ways. The `type` and `organization_id` fields appear in the API and not in the file. The `schema_version`, `transcripts[].object_key`, and `derived_data_object_keys` fields appear in the file and not in the API.